**Q: When is it worth putting subagent instructions in CLAUDE.md?**

Anthropic's April 7, 2026 guide to Claude Code subagents names three situations. The first is when code reviews should always use read-only subagents. The second is when the project has specific research patterns Claude should follow, for instance a research pass triggered first by every architecture question. The third is when behavior needs to be consistent across team members and sessions. CLAUDE.md is the instruction file that Claude Code reads at the start of every conversation, and a subagent is a separate Claude instance with its own context window. Once a code review pattern is defined in CLAUDE.md, every code review request uses it automatically, with no need to spell it out each time.